**Stopping on signal rather than noise**

An eval of a Claude app can only distinguish changes larger than its own noise. If a hill-climb is told to stop when gains fall below an amount smaller than that noise, the rule depends on differences the eval cannot resolve and will never trigger honestly. The remedy in `/claude-api hillclimb` is to take the measured noise floor and place the stopping threshold above it. That threshold is delta, the minimum per-round gain used by the "until plateau" rule.